**Design note: how Claude Code handled agents and approvals in late 2025**

Four Claude Code releases between November 26 and December 10, 2025 addressed three related questions about delegated work.

*Which agent runs the main thread?* The main thread is the conversation the user works in directly. Version 2.0.59 (December 4, 2025) added the `agent` setting, which configured that thread with a specific agent's system prompt, tool restrictions and model. It came paired with the `--agent` CLI flag, which overrode the setting for the current session. The setting thus held the standing choice, and the flag covered a one-session exception.

*Does the user have to wait?* Background agent support came in 2.0.60 (December 6, 2025): agents ran in the background while the user went on working. Version 2.0.64 (December 10, 2025) allowed both agents and bash commands to run asynchronously and to send messages that woke up the main agent.

That 2.0.64 release also consolidated the tools involved. It unshipped AgentOutputTool and BashOutputTool and put a single new tool, TaskOutputTool, in their place. Notes or instructions that mention either of the two older names describe versions before 2.0.64.

*Who answers permission requests?* The `PermissionRequest` hook, added in 2.0.45 (November 18, 2025), approved or denied tool permission requests automatically using custom logic. Version 2.0.54 (November 26, 2025) extended it, so that these hooks could process "always allow" suggestions and apply permission updates.

To find out which of these changes an installation includes, compare its version with the numbers above:

```bash
claude --version
```